A student named Wen is adding video meetings to her capstone project. Her log prints a result code of 0 under the label "error", so she assumes that something broke and spends an evening looking for the fault.

There may be no fault at all. The Zoom plugin, a partner-built Claude plugin in Anthropic's `knowledge-work-plugins` repository, carries a troubleshooting guide for the Zoom Meeting SDK. Beside its table of failed joins, the guide notes that error code 0 often means success. Its example is this value:

```
SDKERR_SUCCESS = 0
```

The word "often" matters, because the guide does not say that zero always signals success. It advises checking the SDK's enum values, the named constants that give each numeric code its meaning. Wen should find the name that matches the code she received before she treats the result as a failure.